**Q: How does Anthropic Sandbox Runtime handle file permissions on Windows, and does it clean up afterwards?**

On Windows, Anthropic Sandbox Runtime (srt) writes explicit access control entries (ACEs) onto the paths you configure. The entries are additive, carry the `(OI)(CI)` flags, and are written for the `srt-sandbox` SID, the security identifier they apply to. Paths listed in `allowRead` or `allowWrite` receive ALLOW entries, and paths listed in `denyRead` or `denyWrite` receive DENY entries. The entries are temporary: srt removes them at `reset()`. This is the Windows counterpart to the `sandbox-exec` Seatbelt profiles that srt uses on macOS and the `bubblewrap` bind mounts it uses on Linux.